One application that needs sandboxed commands to reach `localhost` and another that needs loopback closed cannot run on the same Windows machine under Anthropic Sandbox Runtime (srt). The alpha Windows support has a single loopback mode per machine, and all sessions of all applications using the install have to request it. Each session still writes the request itself, through the `network.allowLocalBinding` key.